# Troubleshooting: a new MCP tunnel is not carrying traffic

**Applies to:** the Claude API's Tunnels API, which manages tunnels for MCP (Model Context Protocol) traffic. It is in research preview.

**Symptom:** `POST /v1/tunnels` succeeded, but MCP traffic does not pass through the tunnel.

**Check for a CA certificate first.** A freshly created tunnel rejects MCP traffic by design. It keeps doing so until one or more CA (certificate authority) certificates have been added to it. If none has been added, that explains the rejection.

**Compare the server URL with the tunnel's `domain`.** The `domain` field of the returned `BetaTunnel` object is the hostname that Anthropic assigned. The URLs routed through the tunnel are those MCP server URLs whose host is a subdomain of that value, so confirm that your URL's host has that form.

**Look for a duplicate tunnel.** Creation is not idempotent. If the request ran twice, you have two tunnels, each with its own freshly allocated hostname. The certificate may have been added to one tunnel while your URL points at the other.

**Rule out a stale hostname.** Tunnel domains are globally unique, and Anthropic never hands one out again, even after its tunnel is archived. A replacement tunnel has a different `domain`, so URLs built on the old one must be updated.

**Related symptom: Tunnels API calls themselves misbehave.** Confirm that each request sends `anthropic-beta: mcp-tunnels-2026-06-22`, which the API requires. Also keep in mind that, as a research preview, the API may change without a deprecation period.